**I figured anyone coming through company SSO or Google has a verified email automatically. True for signing in with Claude?**

Each route has a condition attached. In this Beta Service, and only with the `email` scope, a sign-in's ID token sets `email_verified` to `true` in three situations. For Google, Google has to report the address as verified. For an organization's single sign-on (SSO), the address has to be on one of that organization's verified domains. The third route is an emailed sign-in link or code that Anthropic sent to the address and the person used to sign in to Claude. Read the claim itself instead of inferring from the login method, and treat a missing claim at sign-in as unverified.